**Filling the sidebar of a watch-face builder**

A smartwatch app studio wants a sidebar that lists everything its Claude Opus 5.6 coding agent reports while it works. The system prompt already asks for a plan and status notes. What remains is getting all of them on screen.

Claude Opus 5.6 sends these progress updates in two forms. The plan and most short updates are `text` blocks. Updates longer than a sentence or two are progress-update `thinking` blocks, which are empty by default. Showing both kinds takes two steps.

First, the request to the Claude API uses the `thinking-display-updates-2026-08-18` beta and this setting:

```json
"thinking": {"type": "adaptive", "display": "updates"}
```

Each progress-update block then carries a summary of its update, while the model's reasoning stays hidden. Second, the sidebar renders every `text` block and every `thinking` block that has text in it.